**Q: Our repo has a bot that merges when someone comments `/merge`. A comment is only text, so Claude Code in auto mode can post that, right?**

No. The auto mode classifier, which reviews Claude's actions in place of your approval, blocks by default any comment that is itself a command to automation. A bot's `/merge` or `/deploy` qualifies, and so does `atlantis apply`.

Three related pull request and CI actions are on the same default block list:

- Merging a pull request that no human has approved
- Approving a pull request that is Claude's own
- Disabling CI checks

Claude therefore can't get around review by approving its own work, switching off the checks, or asking the bot to merge.